`slack_channel_id` identifies the channel when a Claude Tag Bundle, a named set of access for Claude, is attached to a Slack channel. It takes the channel's `slch_` ID, which is not Slack's own channel ID. In the Python SDK, the field sits in the `target` argument, after the Bundle's ID:

```python
client = anthropic.Anthropic()

target = client.beta.organization.claude_tag.bundles.targets.create(
    "capp_011CZkZjLP1cWxj5EtMmdgbq",
    target={
        "type": "slack_channel",
        "slack_channel_id": "slch_011CZkZmRt4vNq8sHbYw2KdX",
    },
)
```

Members of that channel can then use the Bundle through Claude, so attach sensitive Bundles only to private channels. The Claude Tag API is a beta for Claude Enterprise organizations only.